**Customer reports "This invitation has expired"**

*My customer forwarded our Verification Portal link to their admin, who sees "This invitation has expired." Who fixes that?*

You do. Anthropic's Verification Portal shows that message when the enrollment link for a Claude API user profile expires before an admin or owner of the customer's Anthropic organization opens it and logs in. The portal also tells them to ask your platform for a new link, so expect the request to come to you.

Links last about an hour, until the `expires_at` time returned at creation. Create a new one for the same user profile, since each call returns a fresh link, and send it to the admin or owner.